**Decision guide: Foundation or Enterprise for agent security controls**

Anthropic's "Zero Trust for AI agents" guide describes Foundation as minimum viable security for smaller deployments or initial implementations, and Enterprise as the level that most organizations with significant deployments should target. Moving up means strengthening existing controls rather than replacing them. The questions below help place a deployment on three controls.

**How are inputs checked?**
- A deployment is at Foundation if it validates input formats against expected schemas, enforces maximum lengths, and rejects obviously malformed inputs.
- It reaches Enterprise when content filtering with known attack pattern detection is added. That means matching known injection techniques, filtering encoded payloads, and blocking inputs with suspicious instruction patterns before data is passed to the agent.

**How are outputs checked?**
- Foundation scans outputs for patterns that match PII, credentials and sensitive business data. Detected content is blocked or redacted, and filtering events are logged.
- Enterprise performs semantic analysis before delivery. It examines meaning rather than just patterns, detects attempts to encode sensitive data, and identifies outputs that might enable social engineering.

**How are configurations controlled?**
- Foundation keeps agent configurations in version control, requires review for changes, and maintains the history of all changes.
- Enterprise adds signed configurations with deployment verification. Approved configurations are cryptographically signed, signatures are verified before deployment, and unsigned or invalidly signed configurations are rejected.

According to the guide, Foundation might meet an organization's risk tolerance on its own, depending on size and needs, but for most it will satisfy risk requirements only for small businesses and teams.